**Decision guide: which eval audit findings go first?**

After auditing an eval that compares models, prompts or configurations for a Claude API application, you will often hold several findings. Order them by severity using one question: is this problem likely to make the numbers actively misleading, or does it only add noise or limit generality without flipping the conclusion? The first kind leads the report and the second kind follows.

Four checks help place a finding in the top tier.

**Does the harness score infrastructure errors as failures?** If a run that broke for infrastructure reasons is recorded as a failed case, the score blends errors in the scaffolding with real mistakes by the system being tested. Lead with it.

**Is "no answer" treated as "negative"?** An eval that merges the absence of an answer with an answer of "negative" is counting two different outcomes as one. This is also high severity.

**Was the train/test split selected by score?** When an eval is hillclimbed (improved over repeated rounds), the train slice is used for iteration and the test slice is held out. Picking train cases by low baseline score invites regression to the mean, where those cases "improve" on re-run through chance alone. The split should be random, and a score-selected one belongs at the top of the report.

**Is the noise floor larger than the effect being sought?** The noise floor is the half-width of the paired-difference 95% confidence interval. For a pass-rate it is roughly `1/sqrt(n·R)`, with n cases and R repetitions, so 25 cases × 2 reps gives about ±14 points. If the owner hopes to detect a 5-point gain with that setup, the eval cannot resolve it, which makes the finding high severity.

A "yes" to any of these puts the finding ahead of all second-tier items.